**From raw cell measurements to a lab meeting slide in four steps**

Producing one lab meeting slide from a week's measurements of how cells responded to a drug sounds like a single job. Pulled apart, it begins with cleaning, where background readings are subtracted and failed samples dropped. Statistics follow, setting each dose against untreated cells. Next comes a figure with the data plotted and significant differences marked. Last is the draft slide, which combines a title, that figure and three lines of text. This four-step breakdown is the worked example in Claude Academy's beta course AI Fluency for Scientists.